Seeing where impression share is won and lost is the purpose of placement-level reporting, while wasted-spend audits and search-term reporting are meant to show where ad dollars went. All three are part of Adspirer Retail Media Ads, a retail media plugin on the Claude marketplace, according to its listing. The metrics covered by the plugin's analytics are spend, impression share, conversion rate, CTR, CPC, ROAS, TACoS and ACoS.